Hana, a site reliability engineer, reviews a nightly job that records each colleague's spending cap at a Claude Enterprise organization. The job's author handled exactly one failure and treats every other response as success. Hana suspects that this is too narrow.

She is right. The job calls List Effective Spend Limits (`GET /v1/organizations/spend_limits/effective`), a beta Claude API endpoint for Claude Enterprise organizations only. Its one endpoint-specific error code is `organization_type_not_supported` (HTTP status 400), given in `error.details.error_code`. Like any method, though, it can also return the Claude API's general HTTP errors. Hana's fix, in Python, tests the status first:

```python
if status == 200:
    rows = body["data"]
else:
    details = body.get("error", {}).get("details") or {}
    if details.get("error_code") == "organization_type_not_supported":
        raise SystemExit("Unsupported organization type")
    raise SystemExit(f"Request failed with HTTP {status}")
```